**Will the Compose stack for self-hosted Claude Managed Agents run on Arm? And my spare VM has just one CPU, so am I stuck?**

Arm works, and so does x86-64. The Docker Compose stack calls for a host with at least two CPUs on either architecture.

A smaller host has a way forward. Set `CMA_SANDBOX_CPUS` to the host's CPU count when you create `.env`, the file beside `docker-compose.yml` that Compose reads the stack's secrets from. For your single-CPU VM, add this line:

```bash
CMA_SANDBOX_CPUS=1
```

The value should match the number of CPUs the machine really has. As with any Compose deployment of self-hosted Claude Managed Agents, this is a development setup.